**Ending a former Claude Code teammate that you resumed yourself**

Use `/exit` at the session's own prompt to close a former agent team teammate that you brought back with `claude --resume` and whose shutdown approval was refused. The refused approval sent nothing and didn't shut anything down, so the session stays open until you end it. You can recognize the situation by the text in that session's tool result, which starts `Only a teammate can approve a shutdown request, and this session is not running as one`.